Suppose an eval case asks for the latest version of a library, and a new release has appeared since the expected answer was recorded. A Claude API application that names the new version loses the point, although it is right and the key is outdated. Prices, dates and API responses carry the same risk, so an auditor should find out when the gold answers for such cases were last verified. Claude Platform's eval health checklist lists this problem as staleness.